**Q: Can I rely on the due dates built into Claude's entity-compliance skill without checking them?**

No, and the skill itself warns against it. The filing deadlines in the reference table of the entity-compliance skill, part of Anthropic's corporate-legal plugin, reflect publicly available requirements as of the skill's build date. State filing requirements and due dates can change after that. The skill puts the instruction in bold: "Always confirm deadlines with your registered agent or directly with the relevant Secretary of State before relying on them for compliance purposes." Treat a date in the tracker as reference information until the agent or the Secretary of State has confirmed it.